Six to eight charts illustrate the company itself on pages 6-17 of an initiation report built with Anthropic's initiating-coverage skill. The business model is drawn as a flow chart, company history as a horizontal timeline, and funding history as bars with a valuation line. Customer segmentation takes a pie or tree map. An organization chart, a product portfolio matrix, a geographic revenue breakdown and a customer cohort retention chart complete the eight options. The skill's report template, in the equity-research plugin of anthropics/financial-services, names these pages Company 101.